Does your identity provider keep a person's value of a claim fixed and never reassign it to anyone else? A self-hosted Claude Managed Agents server does not verify this, so it takes the operator's answer when an OpenID Connect issuer identifies callers by a `subject_claim` other than `sub` or `oid`. Without a confirmation, the agent tokens that the server issues leave out the `actor_sub` and `actor_iss` claims. The confirmation is `stable_subject: true` in that issuer's `auth.issuers` entry, replacing the default `false`. For issuers that use `sub` or `oid`, the field has no effect.